"Keep Claude in character" is one entry in the set of prompting techniques for making Claude's responses more consistent, alongside specifying the output format, constraining with examples, using retrieval and chaining prompts. It applies to role-based applications, in which Claude acts as a defined persona. A consistent character in such an application takes deliberate prompting, through a system prompt that sets the role and a list of likely scenarios with expected responses.